Confidence to move faster as models get better comes from a measurement foundation, in the view of one security executive. That foundation consists of evaluations built early, evaluations that reflect real customer value, and a feedback loop from the real world, with measurement getting as much investment as the agent. The view belongs to the Head of Applied Cyber at Doppel, the anti-phishing platform, who offered it as a lesson Doppel learned in Anthropic's case study.